Over a hundred handoffs between individuals occur as a medical record travels from the ED, or emergency department, up to the back office and on to a patient caring for themselves at home with follow-ups. Epic's SVP of R&D Seth Hain cited that figure to Anthropic, arguing that someone who understands it and has spent time immersed in it can direct AI tools toward the next generation of software and capabilities. The skill he ranked as most important was openness to adapting.